`cache_control` and `diagnostics` are the two arguments that switch on prompt caching and cache diagnostics together in a first-turn call with the Anthropic Python SDK. Cache diagnostics is the Claude API feature that reports where consecutive requests diverged. Setting `previous_message_id` to `None` opts in while there is no earlier response to compare, and the call goes through the beta namespace although the feature is stable.

```python
client = anthropic.Anthropic()
SYSTEM = "You are an AI assistant analyzing a large document. <document>...</document>"

r1 = client.beta.messages.create(
    model="claude-opus-5-6",
    max_tokens=1024,
    cache_control={"type": "ephemeral"},
    system=SYSTEM,
    messages=[{"role": "user", "content": "Summarize section 1."}],
    diagnostics={"previous_message_id": None},
)
```